Two months after launching a small software company, a founder has realized that few people know it exists. He wants to grow a following by writing online, and while browsing add-ons for Claude he tries to judge which were made with someone like him in mind.

The Typefully listing on Claude's marketplace names its intended users directly. It calls Typefully, a scheduler for X (Twitter), LinkedIn, Substack, Threads, Bluesky, and Mastodon, "Purpose-built for founders building an audience, creators trying to post consistently, and marketers running brand accounts." The founder matches the first of those three groups. The other two are creators whose aim is a steady posting habit and marketers responsible for a brand's accounts. This description is the listing's own account of whom the product serves.